Does a polling job on Claude Platform on AWS have to loop over regions to catch all Safety Cases? It does not, because whichever regional base URL it calls answers with the cases from all regions. Nor must the job identify a workspace, as requests to the beta Safety Cases API on this platform work without the `anthropic-workspace-id` header.